**Can I build a complete tool audit log from tool call frames alone?**

*Hi all! I figured each Inference hooks tool call frame would give me the call plus what it returned.*

It won't be complete. In Inference hooks (Claude Enterprise only), a tool call frame carries each call's arguments and no result. Some calls might be left out, and a response containing only such calls triggers no frame.

Your server sees a result only if it's sent back to Claude in a later prompt frame, normally as a `tool_result` block. In Claude Code and Cowork, a result that arrives while Claude is busy with something else can appear as a `text` block in a `user` message. Some results are replaced by a placeholder or omitted.